A small studio runs a podcast production app whose agent drafts show notes and chapter lists. Their workaround is to ask the agent to print each document in its reply, then cut the text apart with string matching. It breaks whenever the formatting shifts.

Claude Managed Agents offers a direct route. Files that the agent writes to `/mnt/session/outputs/` during a session, meaning one run of the agent, can be listed and downloaded afterwards through the Files API. In the TypeScript SDK this is the beta namespace `client.beta.files`. The studio has the agent save its documents in that directory, then collects them by session ID:

```typescript
const files = await client.beta.files.list({
  scope_id: session.id,
  betas: ["managed-agents-2026-04-01"],
});
for (const f of files.data) {
  if (!f.downloadable) continue; // the list also holds mounted files
  const resp = await client.beta.files.download(f.id);
  const buffer = Buffer.from(await resp.arrayBuffer());
}
```

Each `buffer` holds the bytes of one document.